**New to Claude Code. How do I stop it from keeping its own memory between sessions?**

Turn off auto memory with the Boolean setting `autoMemoryEnabled`, which defaults to `true`:

```json
{
  "autoMemoryEnabled": false
}
```

With `false`, Claude stops both reading from and writing to the auto memory directory. The key works in any Claude Code settings file: user, project, local or managed.

If you would rather not edit JSON, run `/memory` during a session and toggle auto memory there. Claude Code saves that choice as `autoMemoryEnabled` in your user settings, `~/.claude/settings.json`. One override to know about: the `CLAUDE_CODE_DISABLE_AUTO_MEMORY` environment variable takes precedence over this key for a single session.